**Opus and Fable look close on benchmarks, so how do I decide between them?**

Let your own testing decide. Anthropic's rule of thumb, from its July 24, 2026 model selection article, is to choose Fable if your evals or internal testing show Opus struggling on some tasks. If Opus already clears your quality bar, its speed and price profile may make it the better choice.

Anthropic acknowledges that the choice may not seem clear on the surface, since both classes excel at coding, long-running agents and knowledge work. It says that in real-world situations, larger models such as Fable tend to have more wisdom, creativity and writing skill than models such as Opus, despite similar benchmark scores.